**`matches no tool · check for typos` in Claude Code**

This warning row appears below the startup banner of an interactive Claude Code session, from v2.1.305 on. It names a deny or ask permission rule whose tool name Claude Code doesn't recognize, repeating the rule as you wrote it:

```text
⚠ Deny rule Bsh matches no tool · check for typos
```

The rule doesn't apply to the tool you meant, so a deny rule written as `Bsh` isn't applied to Bash. Correct the tool name in the rule, for example `Bash` in place of `Bsh`.